pypdf, a Python library for PDF files, was what the cloud security company Wiz depended on before it migrated the code to Go with Claude Code. Because Wiz's codebase is in Go, running pypdf meant wrapping it in a resource-intensive sandbox, essentially a mini virtual machine. Anthropic's customer story says the sandbox hurt performance and couldn't run everywhere. Some environments used it, others relied on incomplete Go packages, and different tools produced different results for the same file.